**Q: Refactoring time: both loops in our Claude Managed Agents reconnect (TypeScript) start with a `continue` guard. Can I merge them into a single shared filter?**

The guards test different things, so keep them separate.

The loop over `events.list()` history drops events that haven't been processed:

```ts
if (!event.processed_at) continue
```

Such an event is still queued behind earlier ones. The live stream will send it once it has been processed, so the history pass leaves it alone and doesn't record its ID as seen.

The loop over the live stream drops items that lack an ID:

```ts
if (!('id' in event)) continue
```

Those are live previews. They have no `id`, and the deduplication that follows this guard is keyed on `event.id`.